**Q: I was reading about the skills in Windsor.ai for Social Ads. I assume `facebook-ads` only deals with Facebook, so Instagram ads need some other skill?**

That assumption is mistaken. In the Windsor.ai for Social Ads plugin for Claude, the `facebook-ads` skill analyzes and manages Meta Ads, and that covers both Facebook and Instagram ad placements. It is one of the plugin's platform skills, each of which analyzes and manages ads on one ad platform through Windsor.ai. The others are `linkedin-ads` for LinkedIn Ads, `pinterest-ads` for Pinterest Ads and `snapchat-ads` for Snapchat Ads. A question about Instagram ad performance belongs with `facebook-ads`.